A developer at a customer support software company has been asked to let the product assemble new AI agents for clients, instead of having engineers build each one by hand. He also worries about how to check that such a system still works when the underlying model changes.

Cresta faced a similar task and built Conductor, an agent that builds other agents. It built Conductor on the Claude Agent SDK, turning its CX (customer experience) expertise into an agent builder.

On his second worry, the Cresta team evaluates Conductor with every new Claude model. The story "How Cresta turned CX expertise into an agent builder on the Claude Agent SDK" covers both how Conductor was built and how the team runs that evaluation each time a new Claude model arrives.